A designer hands over three status labels for a film club's chat window: "deciding", "opening page" and "writing". The developer has to work out which moments in a live reply should flip each label.

When a Messages API response that uses the web fetch tool is streamed, the fetch events arrive in this order:

1. A `content_block_start` event opens a `server_tool_use` block whose `name` is `web_fetch`. This marks the decision to fetch.
2. A `content_block_delta` event of type `input_json_delta` carries the URL in `partial_json`.
3. The stream pauses while the fetch runs.
4. A `content_block_start` event delivers the `web_fetch_tool_result` block.
5. Claude's response continues.

The URL event looks like this:

```sse
event: content_block_delta
data: {"type": "content_block_delta", "index": 1, "delta": {"type": "input_json_delta", "partial_json": "{\"url\":\"https://example.com/article\"}"}}
```

"Deciding" fits step 1, "opening page" covers steps 2 and 3, and "writing" begins after step 4.